# The life of a thread in a Cowork project

A Cowork project in Claude Desktop groups local folders, instructions and memory for a recurring area of work. It also has threads if the organization deploys Claude Desktop with its own model provider and has turned on the project coordinator. A thread is where Claude carries out a piece of work, apart from the project's own chat.

**Starting.** In any such project, you can ask Claude to suggest what to start. A suggestion becomes a thread only when you select it, and Claude starts none of them by itself.

**Following pull requests.** Where the organization has set up the GitHub connector, a thread by default follows the pull requests that it opened. Claude continues the work in that thread when a reviewer comments, when a check fails, or when the pull request is merged or closed. This happens while Claude Desktop is open. If the thread's permission mode lets it, Claude can push changes without asking you first.

**Finishing.** Once the work is done, Claude marks the thread as resolved. The thread's menu lets you reopen it, and it opens by itself when there is something new in it.

**Deleting.** When you delete a thread from its menu in the project, the files that Claude made in it remain with the project, in a folder named after the thread. A file already there with identical content isn't added a second time. Any other file whose name is taken gets a number, as in `costs 2.xlsx`. Should the project be unable to keep the files, for example because one can't be read, the app asks you again before it deletes them along with the thread.